**`end_turn` on a compaction response means it finished fine, right?**

*On normal calls I read that value as good news.*

Not here. For on-demand compaction on the Claude API (beta `compact-2026-09-04`), only `stop_reason: "compaction"` comes with a summary block. An `end_turn` means the summarization call produced no text, so you get a 200 with empty `content`. It is one of five values that can appear on a response with no block:

- `max_tokens`: the summary was cut off.
- `model_context_window_exceeded`: the summarization prompt had no room.
- `end_turn`: no text was produced.
- `refusal`.
- `tool_use`.

Each of these is the summarization call's own stop reason, passed through to you, so log it when an attempt yields nothing.